**Q: If I break the YAML in a Claude Code skill, it just fails to load, doesn't it? I'm counting on that as the safe outcome for my deploy skill.**

Don't count on it. When the YAML between the `---` markers of `SKILL.md` is invalid, the skill can still load, and it can do so without limits such as `disable-model-invocation`. That field, set to `true`, is what prevents Claude from triggering a skill automatically, so a syntax error can leave your deployment skill available without the restriction you intended.

Check that the frontmatter is valid YAML after each edit. A well-formed block looks like this:

```yaml
---
name: deploy
description: Deploy the application to production
disable-model-invocation: true
---
```